**Claude on cloud platforms: three changes from autumn 2025**

Claude models are reachable through the Claude API and also through cloud providers, and a change on one platform does not always apply to the others. Three releases from late 2025 illustrate how to read platform conditions.

**Microsoft Foundry.** Claude in Microsoft Foundry launched on November 18, 2025. It brings Claude models to Azure customers, who pay through Azure billing and authenticate with OAuth. The offering exposes the full Messages API. The capabilities named at launch were extended thinking, prompt caching in both 5-minute and 1-hour durations, PDF support, the Files API, Agent Skills and tool use.

**Amazon Bedrock.** From November 21, 2025, search result content blocks can be used on Amazon Bedrock without a beta header. This change was announced for Bedrock specifically.

**Amazon Bedrock and Vertex AI pricing.** Global endpoint pricing was introduced for these two platforms on September 29, 2025. Prices on the Claude API were not affected, so a team that calls the Claude API directly saw no difference from it.

Beta status can also split by platform. Structured outputs, the feature that guarantees that Claude's responses conform to a schema, left beta on the Claude API on January 29, 2026 for Claude Sonnet 4.5, Claude Opus 4.5 and Claude Haiku 4.5. On that date the feature remained in beta on Amazon Bedrock and Microsoft Foundry. A team that deploys the same application on the Claude API and on Foundry therefore needs to confirm a feature's status separately for each one.